One row per document and one column per schema column is the shape of the grid that Anthropic's corporate-legal plugin writes to Google Sheets. Documents start at row 3, because the first row is a merged cell containing the work-product header and the second contains column labels. Each document is identified by name or link in column A, leaving column B and everything after it for the schema columns. The tabular-review skill names this sheet `Review`.